**Building Versus Running: The Claude Models Behind J.Crew's Style Advisor**

J.Crew's Style Advisor, an AI stylist launched on JCrew.com on November 12, 2026, relies on one pair of Claude models for its creation and a different pair for its conversations with customers.

| Phase | Model | Job |
|---|---|---|
| Building | Claude Fable 5.1 | Planning how Style Advisor should reason like a stylist |
| Building | Claude Opus 5.5 | Building a working prototype in Claude Code |
| Running | Claude Sonnet 5.5 | Acting as the stylist and deciding each step of the response |
| Running | Claude Haiku 5.5 | Handling quick, focused tasks |

On the building side, J.Crew's product team did both the planning and the prototyping. The planning went to Claude Fable 5.1, which Anthropic describes as its model for complex, open-ended work. Once the prototype made with Claude Opus 5.5 was working, J.Crew's engineers brought it to production.

The running side operates inside every customer conversation, and it splits decisions from fast tasks. Claude Sonnet 5.5 determines what happens at each step, while the short jobs given to Claude Haiku 5.5 keep Style Advisor's answers quick.

Paul Smith, Anthropic's Chief Commercial Officer, drew the same contrast when he described the work of J.Crew's team: "They used a frontier model to build the experience and faster, more efficient models to run it, so customers get quick answers that stay true to the brand's styling."